**Q: One of our users gave a connector tool a standing approval a while back. If I now restrict that tool centrally in Claude Desktop on 3P, who wins? And is the restriction merely hiding buttons in the dialog?**

Your policy wins. Tool restrictions for a managed MCP server live in the `toolPolicy` of its `managedMcpServers` entry, and these managed policies take precedence over user grants. If you set the tool to `"ask"`, every call that Claude makes needs approval despite the earlier grant. With `"blocked"`, the tool is removed from Claude's session.

The restriction isn't cosmetic either. Claude Desktop enforces `toolPolicy` in the desktop host process, not only in the prompt UI that the user sees.